**`page` and `next_page` on List Service Account Workspace Members**

`page` is an optional string query parameter of List Service Account Workspace Members, a beta Claude API endpoint. It takes the opaque cursor found in the `next_page` field of a previous response and fetches the following page:

```
GET /v1/organizations/workspaces/{workspace_id}/service_accounts?page={next_page}
```

When `next_page` comes back as null, there are no more results to request.